**Telling which change actually saved the money**

If several cost levers are switched on together for a Claude API agent, the final bill cannot reveal how much each one contributed. Adding them singly and recording cost per task after each addition separates the effects. Anthropic publishes a notebook that follows this procedure on a working agent and that developers can run themselves. It is the cookbook on cost optimization for the Claude API, available at platform.claude.com/cookbook/cost-optimization-cost-optimization.